**Just want to poke at my repo from the terminal and knock out the odd one-off task. Do I need the Agent SDK?**

No, use the Claude Code CLI. It is the terminal interface to Claude Code, designed for everyday interactive use, and it is the right choice both for interactive development and for one-off tasks you run from a shell. The Claude Agent SDK serves a different purpose: it is a Python and TypeScript library for embedding Claude Code's agent inside an application you write and operate. Since you are the person at the keyboard working with Claude directly, there is no application to embed anything in, and the CLI covers what you described.